Running the test script on a laptop proves little for a port authority's berth-scheduling assistant, which will live on Azure Kubernetes Service (AKS). The developer needs evidence that the cluster itself can obtain Claude API credentials.

With Entra Workload Identity and Anthropic's Workload Identity Federation, the check is run from inside a labeled pod. The pod sends its Kubernetes-projected token, the file at `AZURE_FEDERATED_TOKEN_FILE`, to Microsoft Entra's token endpoint as a federated `client_credentials` assertion with the scope `api://<APP_ID>/.default`. It then exchanges the resulting Entra access token at `POST /v1/oauth/token`.

A working setup shows three signs: the status is `200`, the `access_token` starts with `sk-ant-oat01-`, and `expires_in` is present as a number of seconds. A failed exchange instead returns `401` `authentication_error` with the message `Authentication failed`, and the deny reason is on the Claude Console's authentication history page.